**Claude API spans that show up in a trace of their own**

Sometimes a backend receives `claude-platform` spans, the Claude API's server-side OpenTelemetry spans, that are not nested under any application or SDK span. A Console telemetry destination covers every client in the organization, SDK or not, and the API reports requests even when they carry no trace context. It places those spans in a new trace. For such a request, the missing piece is the `traceparent` header, which the Claude SDK adds to its requests. Destinations are in beta and work on the Claude API only.